**Switching off the Artifact tool in Claude Code**

One `false` is enough to turn off Claude Code's Artifact tool, whichever settings file holds it. If `.claude/settings.json` contains that `false`, then `~/.claude/settings.json`, `.claude/settings.local.json`, and managed settings cannot re-enable the tool. The key that takes the value is `enableArtifact`, which should be used instead of the deprecated `disableArtifact`:

```json
{
  "enableArtifact": false
}
```